**A denial stops every tool call at once**

When an AI security server says no to the tool calls in a response, all of them are halted, and the response closes with the error that a denied prompt would produce, `deny_reason` included. Whatever text reached the user ahead of the first tool call stays delivered. Saying yes lets the calls execute and the response carry on. No separate reply format is needed: Inference hooks (Claude Enterprise only) use the same verdict body and rules, with `allow` or `deny`, for this request type, the tool call frame.